**How to fetch an inclusion proof for an Access Transparency event**

An inclusion proof is the set of hashes that links one event to the root hash of a signed checkpoint in your organization's Access Transparency log. The log is in beta, and you read it through the Compliance API with the same key and scope that you use for the Activity Feed.

1. Take the event from the Activity Feed and read its `transparency_log_leaf_index`. This is the event's position in the log. You cannot request a proof by activity ID, so the index is your handle.
2. Call `GET /v1/compliance/transparency_log/inclusion?leaf_index={index}`. The `leaf_index` parameter is a required integer, zero or greater. An `organization_id` string may also be sent and is optional.

```bash
curl --fail-with-body -sS -G \
  "https://api.anthropic.com/v1/compliance/transparency_log/inclusion" \
  --data-urlencode "leaf_index=41" \
  -H "x-api-key: $ANTHROPIC_COMPLIANCE_ACCESS_KEY" \
  -H "anthropic-version: 2026-10-21"
```

3. Read the four response fields. `type` is always `transparency_log_inclusion_proof`. `leaf_index` repeats the value you sent. `hashes` holds the audit path as base64 sibling hashes, beginning at the leaf and ending at the root. `checkpoint` is the latest signed checkpoint, which states the tree size.
4. Check the proof using the event bytes that you fetched from the feed, against the checkpoint that came in the same response.

Leaving out `leaf_index`, or sending something other than a non-negative integer, produces a `400`. A `404` for an index that the feed served you is temporary: the latest published checkpoint does not yet reach that position, and a covering one follows shortly. Wait briefly and repeat the call.